A teammate checked the test outputs of Sofia's charting skill and sent back a list of ticks with comments like "looks fine" and "not great". Sofia can't tell what was wrong with the one marked "not great", so she doesn't know what to fix.

Grading in Agent Skills evals is more exact than that. It means evaluating each assertion (a verifiable statement about what the output should contain or achieve) against the actual outputs and recording PASS or FAIL with specific evidence. The evidence quotes or references the output instead of stating an opinion.

Sofia asks for a regrade in that form. For "Both axes are labeled", the result is FAIL with the evidence "Y-axis is labeled 'Revenue ($)' but X-axis has no label". For "The chart title or caption mentions revenue", it is PASS with "Chart title reads 'Top 3 Months by Revenue'".